A DevOps engineer added a pipeline step that applies the company's digital signature to every executable and library in the release folder. Since then, the team's meeting app, built on the Zoom Windows Meeting SDK, reports Error 105035.

The Zoom plugin's deployment guide, in Anthropic's knowledge-work-plugins GitHub repository, names the cause: protected SDK files were re-signed. Eight files cannot be re-signed or have new digital signatures added, and doing so causes Error 105035 and fatal errors:

```
CptControl.exe
CptHost.exe
CptInstall.exe
CptService.exe
CptShare.dll
zzhost.dll
zzplugin.dll
aomhost64.exe
```

The fix is not to sign them. He should change the code signing process so that it skips these eight files during build and deployment. This guidance is based on Zoom Windows Meeting SDK v6.7.2.26830.